# Design note: sizing SSH hosts for Claude Desktop on Windows with the OpenSSH client

**Context.** A Claude Desktop SSH remote session from a Windows device that uses the OpenSSH client isn't a single login. The device signs in at least twice whenever it connects or reconnects, and each terminal adds one more sign-in. If the host also runs Windows, it needs at least one further sign-in each time. Four design points follow.

**Login limits.** These sign-ins are open simultaneously. A per-user login limit on the host must have room for all of them. For example, one connection with two terminals takes at least four sign-ins, and at least five on a Windows host.

**Traffic routing.** A load balancer or round-robin DNS name in front of several machines has to send every connection from a given device to the same machine.

**Authentication prompts.** A password or key passphrase that the user types is repeated by Claude Desktop for the remaining sign-ins of that connection. One-time codes, push approvals, and security key touches work differently: a host that requires one of them asks again at every sign-in, so the user answers several prompts for one connection.

**Saved passwords.** When the session's host asks for the account password, the sign-in dialog offers a **Remember password for `<host>`** checkbox. An organization that wants this turned off sets `disableSshSavedPasswords` to `true`, and does so before devices begin using the OpenSSH client. The key goes in Claude Code managed settings on the device. The Enterprise Admin Console can't deliver it, and neither can a bootstrap server.